# How to attribute spans to a user on a direct-provider deployment of Claude for M365

When Claude for Excel, PowerPoint, Word, or Outlook runs on Amazon Bedrock, Google Cloud Vertex AI, Microsoft Foundry, or an LLM gateway, the spans reaching your OpenTelemetry collector usually name nobody. The attributes `user.email`, `user.bucket`, `user.account_uuid`, `organization.id`, `org.rate_limit_tier`, and `org.type` need a Claude account or Claude for Government sign-in (the latter never gets `org.rate_limit_tier`). Members who sign in through the Enterprise Admin Console get the first three only.

**1. Do not use `session.id` as an identity.** It is random, created when the task pane loads, and replaced whenever the chat is cleared, such as on a new chat, deleting all chats, or signing out. It also stays the same when someone opens an earlier chat from history, so one value may span several chats.

**2. Add your own resource attribute.** Set `otlp_resource_attributes` through a manifest, ID token claims, or a bootstrap endpoint. For a value that differs per user, use a bootstrap endpoint or a claim. This bootstrap response labels one user's spans and log records:

```json
{
  "otlp_endpoint": "https://otel-collector.example.com",
  "otlp_resource_attributes": "enduser.id=alice@example.com,team.name=platform"
}
```

The value must be one JSON string of comma-separated `key=value` pairs, and no value can contain a comma. The add-in ignores this key when users sign in with a Claude account.

**3. Avoid accidental overrides.** The add-in already sets `service.name` (`office-agent`), `service.version` (`1.0.0`), and `git.sha` (the build commit) on every span and log record. Reusing one of these keys replaces the add-in's value. Keep `git.sha` intact, because `service.version` is fixed and cannot identify the build.